**Adding a new Skill through the Claude API**

A developer who has written a Skill, meaning a directory of files with `SKILL.md` at its root, and wants to register it through the Claude API sends a `POST` request to `/v1/skills`. That operation is named Create Skill and belongs to the API's beta endpoints. On Anthropic's own API host, the full address of the request is `https://api.anthropic.com/v1/skills`.